**Supplying your own session identifier (Python Agent SDK)**

Session IDs in the Python Agent SDK are generated automatically unless the application provides one. A self-chosen ID has to be a valid UUID string, and it is passed through the `session_id` field of `ClaudeAgentOptions`. Pairing that field with `resume` (a session ID to resume) or `continue_conversation` (continue the latest conversation) is permitted only when `fork_session` is set as well.

```python
import uuid
from claude_agent_sdk import ClaudeAgentOptions


def forked_options(old_id: str) -> ClaudeAgentOptions:
    return ClaudeAgentOptions(
        resume=old_id,
        fork_session=True,
        session_id=str(uuid.uuid4()),
    )
```